# Decision guide: when a contacts file doesn't parse as expected

The tres-import-contacts skill, part of the TRES Finance plugin for Claude Code, expects a CSV or XLSX file with the columns "Contact Name", "Contact Address" and "Contact Tag". Some file problems it works around by itself, and others it sends back to the user.

**Problems the skill absorbs**

- *Was the CSV saved by Excel?* The skill notes that such files include a UTF-8 byte-order mark, or BOM (`\ufeff`), which corrupts the first column header. It therefore always opens CSVs with `encoding='utf-8-sig'`.
- *Did comma parsing fail to find the expected headers?* European Excel exports separate fields with `;` instead of `,`, so the skill retries with a semicolon delimiter.
- *Does the XLSX sheet seem to end in blank rows?* The Python library openpyxl reads empty rows at the end of a sheet. Any row whose values are all `None` or empty is skipped.

**Problems the user hears about**

- *Does the first row lack recognizable column names?* Claude is told to describe the expected format and ask the user to fix the file.
- *Is there no "Contact Address" column?* The file isn't usable. The skill reports which columns it found and which it expects.
- *Are there headers but no data rows?* The skill tells the user so.
- *Is Contact Name blank on every row?* The user is told this too, and the skill's reading is that the unfilled template was probably uploaded by mistake.